**Activity Feed events do not depend on where a Claude Tag edit was made**

Activity Feed events for Claude Tag describe the change itself. An edit sent through the Claude Tag API (beta, Claude Enterprise organizations only) and the same edit made in claude.ai record the same events, so querying the feed once returns changes from both places. A few changes are exceptions to this match, and replacing a secret is one of them. Recording happens only while the organization's Compliance API is on.